The `document` content block carries a PDF to Claude in the Messages API. Its `source` object has three fields: `type` set to `"base64"`, `media_type` set to `"application/pdf"`, and `data` holding the base64-encoded file as a string. The block sits in the user message's `content` list, and a `text` block with the question follows it. In Python:

```python
messages = [
    {
        "role": "user",
        "content": [
            {
                "type": "document",
                "source": {
                    "type": "base64",
                    "media_type": "application/pdf",
                    "data": base64_string,
                },
            },
            {"type": "text", "text": "What was CVNA revenue in 2020?"},
        ],
    }
]
```

Here `base64_string` is the encoded PDF.